A background compaction request, the beta Claude Platform call that summarizes a conversation while the conversation continues, counts against rate limits like any other request. Running in the background gives it no exemption. While it is in progress, the application has two requests open at once: the compaction request that is writing the summary and the conversation's own request on the full history.